**A stray question and a crowded chat panel**

Grace, a mobile developer, is deep in a feature with Claude in VS Code. She keeps a browser open for unrelated questions so that they don't clutter the conversation, and she finds the replies hard to pick out among tool activity.

The Claude Code VS Code extension addresses each problem from the prompt box. Typing `/btw` and a question asks a side question without adding to the conversation:

```text
/btw what does this regex flag do?
```

For the clutter, she types `/` and selects **Focus view**. That view collapses tool calls, results, and thinking into expandable rows, so she can read the responses and expand a row when she wants its detail.